Mei, a designer who has started writing her own front-end code, needs a small menu that pops open from a button on her portfolio site. She does not know the current recommended way to build one and hopes her coding agent will check before it starts typing.

The Modern Web Guidance skill, from the Claude marketplace plugin of that name, works in that order. When a user asks the agent to implement a feature, the skill searches for and retrieves the latest best-practice guide before code is written. Mei can use the plugin's own example request:

```
Add a popover menu using modern web APIs
```

The lookup comes first and the implementation second, so the guide is already in the agent's context when it begins writing her menu.